**Whose workspace handles a request made with a customer's token?**

It is yours. When a back end using Claude Platform's Linked billing (beta) sends a request with a customer's own OAuth access token, the request runs in a single workspace belonging to your organization. You have to pick that workspace for each new app, even if you never intend to use those tokens. In the Claude Console, look for **Default workspace for platform auth mode OAuth tokens**, which is the label for the app's `connection_token_workspace_id` setting.